The `server_tools` capability in the Claude Models API reports whether a model accepts the web search and code execution tools. It describes the model, and a supported result doesn't promise that a request using the tool will succeed. An organization's settings can still make such a request fail. An administrator can disable web search, for example, and a request that uses web search can then fail even though `server_tools.web_search.supported` is `true`.